**We use PostHog, and I assumed Product Tracking Skills only writes code for Segment. Is that the case?**

No, the plugin is not limited to Segment. According to its listing in the Claude plugin marketplace, Product Tracking Skills generates production-ready SDK wrapper code for 25+ analytics platforms. The listing names four of them explicitly, which are Segment, Amplitude, Mixpanel and PostHog, and says there are more. PostHog is therefore one of the named platforms. Segment does appear in one of the example prompts, "generate Segment implementation code from our tracking plan", but that is only an illustration of how to ask for code, and the claimed coverage spans more than 25 platforms.